The Claude sidebar in a Google document, spreadsheet, or deck opens through Extensions > Claude > "Open Claude." Expect a permission prompt from Google the first time, which is accepted with "Allow." The sidebar then takes a Claude account sign-in, and turning on connectors at that point is optional. After that the user can ask about the file, for example "What does column F calculate?" These are the start-up steps for the beta extension Claude for Google Workspace.